Five data fields describe one access rule for an organization-owned plugin in Claude Enterprise: `plugin_id`, `target`, `installation_preference`, `created_at` and `updated_at`. The plugin and target pair identifies the rule, so the Plugins API assigns it no `id`. Nothing on it says who made a change; that detail lives on the Activity Feed's `plugin_installation_preference_updated` event, and the plugin's own `updated_at` stays the same. The object carrying these fields has the type `plugin_installation_setting`.